# Upgrade notes: what a cached agent gains by moving from Claude Sonnet 5 to Claude Sonnet 5.5

Suppose a support agent on the Claude API uses prompt caching, runs with thinking enabled, and unlocks a refund tool partway through some conversations. The cache matches on the request prefix, and tools render first, so editing the top-level tool definitions rebuilds the tools, system and messages caches.

**Tool changes.** Claude Sonnet 5 does not support `tool_addition` / `tool_removal` blocks, which add or remove a tool mid-conversation while the cache survives. Claude Sonnet 5.5 does, as do Sonnet 5.6, Haiku 5.5, Opus 4.8, Opus 5, Opus 5.5, Opus 5.6, Fable 5, Fable 5.1, Fable 5.2, Mythos 5, Mythos 5.1 and Mythos 5.2. The feature is in beta. After upgrading, send `mid-conversation-tool-changes-2026-07-01` or `inline-tools-2026-09-15` and leave the top-level tool list untouched.

**Instruction changes.** On Claude Sonnet 5.5, new instructions can be appended to `messages` in place of an edit to the top-level system prompt. No beta header is involved:

```json
{"role": "system", "content": "Refunds are now enabled for this conversation."}
```

The thirteen models that support the tool blocks also accept this message, and Claude Sonnet 5 is not among them.

**What stays the same.** Sonnet 4.6 and later preserve previous-turn thinking blocks by default, which covers both Claude Sonnet 5 and Sonnet 5.5. On either model, a regular user message (one that is not a tool result) sent with thinking enabled leaves the messages cache valid. Opus 4.5 and later, Haiku 5.5, Mythos Preview, Fable 5, 5.1 and 5.2, and Mythos 5, 5.1 and 5.2 behave the same way.